What comes to mind first about a Claude application tends to be whatever stands out to the developer, which may differ from what occurs most often. An eval made only of recalled cases would usually carry that bias. Five to ten such cases still work as a starting seed from which a fuller set grows. This is the role that `/claude-api build-eval` gives to examples hand-written by the developer, which rank below production logs and bug reports.